**After `client.beta.agents.create` returns in Ruby, is there anything from the response I need to save?**

Save `agent.id`. In Claude Managed Agents an agent is persistent: you create it once, and every later `client.beta.sessions.create` call refers to it by that ID. Your application therefore needs somewhere durable to keep the value between runs.

```ruby
# Setup, run once
agent = client.beta.agents.create(
  name: "Coding Assistant",
  model: :"claude-opus-5-6",
  system_: "You are a helpful coding assistant."
)
stored_agent_id = agent.id

# Later, for each session
session = client.beta.sessions.create(
  agent: stored_agent_id,
  environment_id: environment.id
)
```

The `environment` variable is the result of `client.beta.environments.create`. If you plan to use the typed hash form of `agent:`, which names a version, record `agent.version` too.